**Turn four of a chat with our Claude trip planner is a perfectly reasonable reply. Shouldn't the eval give it credit?**

Only if you ignore how the conversation got there. Suppose the planner misunderstood the destination in turn two. Turn four can then be a tidy, sensible continuation of that mistake. A grader that scores each assistant turn independently will mark it "good" even though the conversation as a whole went wrong.

That blind spot is the reason to grade the conversation outcome by default when a Claude app's eval inputs are multi-turn conversations. Per-turn grading remains an option, but use it only when you explicitly want it, knowing that a turn downstream of an earlier wrong turn can still pass.